More of an advisor's clients now hold investments that do not trade on public exchanges, and she finds those holdings harder to make sense of than the rest of their accounts.

iCapital described this trend on Anthropic's Claude for Financial Advisors page, saying that as private markets become a larger part of client portfolios, advisors need easier ways to navigate complexity. By its own description, iCapital combines a comprehensive marketplace with the data and infrastructure to manage specialized investments.

Claude's part concerns that data. According to iCapital, "connecting that data through Claude helps turn investment intelligence into actionable insights." For the advisor, the arrangement iCapital describes is that iCapital supplies the marketplace, data and infrastructure for specialized investments, and the connection through Claude helps turn the information into something she can act on.